Rearranging items on an iPhone or iPad is done by touching and holding, which moves an item up, down or into a section, while "View all" or "Show more" brings up older chats. These controls belong to the side menu of Claude for iOS under the beta new look, a gradual rollout needing iOS 26 or later and the latest app. Sectioned projects sit alongside pins there, and sections show no apps. To get rid of the menu, return to the old look from a computer.